Makebox Horoshop is the name of the connector included in Store Manager for Horoshop by MakeBox, a plugin in the Claude marketplace for managing a Horoshop (Хорошоп) online store from chat. The plugin's listing shows that this connector connects to ua.makebox.ai. It appears first under the listing's "What's included" heading, ahead of the plugin's skills.